Step 2 of the `start` skill in Anthropic's bio-research plugin is titled "Check Available MCP Servers." MCP servers are the data sources and tools that the plugin connects to. The step instructs Claude to test which ones are connected by listing the available tools, to sort the results under "Literature & Data Sources", "Drug Discovery & Clinical" and "Visualization & AI", and to report which servers are connected and which are not yet set up.